Who owns the intellectual property under a target's contract, and who covers whose claims, are two questions in the default M&A review table of Anthropic's claude-for-legal tabular-review skill. Ownership is recorded as `each_owns_own`, `target_owns_work_product`, `counterparty_owns_work_product`, `joint`, `license_only` or `silent`, in the column `ip_ownership`. The other question, "Who indemnifies whom, and for what?", takes its answer from this list:

```yaml
      options: [none, mutual, target_indemnifies, counterparty_indemnifies, ip_only, third_party_claims_only]
```

The "M&A Diligence — Standard" schema gives that column the id `indemnification`.